**The rubric reads well, so why test it?**

A team drafts criteria for scoring replies from its Claude-powered support assistant, and everyone agrees that the wording is sensible. That agreement says nothing about which replies the criteria will favor in practice, and the wrong kind of reply may come out on top. No amount of rereading exposes the problem; only observed grades do. The team therefore has the grader score a handful of cases, about five, and compares every score with its reply. This small trial is the grading pilot.